**Q: The litigation-legal setup interview caps questions at three per turn. A single question with five parts counts as one, correct?**

No, it counts as five. The cold-start-interview skill, which runs setup for the litigation-legal plugin in Anthropic's anthropics/claude-for-legal repository, limits Claude to 2-3 answerable prompts per turn, and subparts are counted: "One question with 5 subparts is 5 questions." The practical test it gives is whether the user can answer without scrolling. If the questions don't fit on one screen, there are too many. Where possible, the skill prefers structured tap-through questions, because they require neither scrolling nor typing.